A document-search vendor serves clients with Claude on Amazon Bedrock from several AWS accounts. It accepted Anthropic's terms a while ago and linked the accounts in the Verification Portal, and it wonders how much remains before it can offer clients zero data retention (ZDR).

If the version it accepted is the one that the portal shows, it needn't accept again. AWS might also have turned on ZDR for some accounts, and the Anthropic account team can say which.

* **Accounts with ZDR:** no opt-in is needed. The vendor checks which end customers (its clients) are eligible, moves all other traffic to an account without ZDR, and continues with the step "Check the models and set the retention mode".
* **Other accounts:** these start with the step "Request access in AWS", even when already linked in the Verification Portal.

On Amazon Bedrock, ZDR applies to a whole AWS account.